# A conversation about who may edit the pricing handbook

Two engineers are planning a quoting agent on Claude Managed Agents. It will use memory stores (beta), text collections mounted into a session's sandbox so that information survives between sessions.

**Ines:** Hundreds of sessions need the pricing handbook. Should we copy it into every session's store?

**Tomas:** One store is enough. Attach it read-only everywhere, and give each session a different, read-write store for its own notes.

**Ines:** My draft doesn't set `access` at all.

**Tomas:** Then the handbook is attached `read_write`, because that's the default. The agent handles customer prompts, fetched web content and output from third-party tools. If an injection in any of those succeeds, malicious content could land in the handbook, and every later session reads it as trusted memory.

**Ines:** Couldn't we just tell the agent not to edit it?

**Tomas:** `"access": "read_only"` doesn't depend on wording. The filesystem enforces it, so the mount rejects the write. Use it for reference material, shared lookups and anything else that the agent doesn't have to modify.

**Ines:** Which tool does the agent use to open the handbook?

**Tomas:** The standard agent toolset, the same file tools it uses elsewhere in the sandbox. We have to enable it when we create the agent. Amazon Bedrock is the exception, with service-run memory tools in place of a mounted directory.

**Ines:** And how do I watch it?

**Tomas:** Follow the event stream. Reads and writes on the mount appear as regular `agent.tool_use` and `agent.tool_result` events for the tool involved.